# Timeline: OffDeal's move to the Claude Agent SDK

OffDeal is an AI-native investment bank that helps founder-led businesses sell their companies. Anthropic's case study of the firm describes its migration to the Claude Agent SDK, a toolkit for building agents on top of Claude Code, in roughly this order.

**1. Full context in every call.** OffDeal used a long-context model from another provider. To preserve accuracy over RAG (retrieval-augmented generation), the team packed the full context into each call.

**2. The limit.** This held up until the team reached the million-token limit. Past that point, API calls simply failed.

**3. The search for workarounds.** The team began investigating custom compaction, auto-summarization and structured note-taking.

**4. The blog post.** An early blog post about the Claude Agent SDK changed the plan. CEO Ori Eldarov noted: "It seems like this is a solved problem with coding when you're traversing super large codebases. How different is really traversing a bunch of files on different buyers from that?" With context management built into the SDK, including subagent orchestration and automatic compaction, the team stopped building workarounds and turned to banking workflows.

**5. The switch.** Failed API calls from context overflow fell to zero overnight. According to Eldarov, the switch alone raised OffDeal's internal eval score from 25% to 60%, a composite score and not a pass/fail rate.

**6. Consolidation.** More than 12 separate agentic workflows were folded into Archie, one general-purpose agent on the SDK with connections to more than 20 data sources.

**7. Further tuning.** Improvements to MCP (Model Context Protocol) design and to prompting lifted the eval score to 85%.